Malpractice exposure is the risk that Anthropic's litigation-legal plugin attaches to inventing legal analysis on inbound demands. For that reason, confirming that a demand letter's cited authorities are good law is left to the user, who can run the flagged cites through a citator or take them to outside counsel. Flagging citations without validating them is a stated limit of `demand-received`, the skill that triages incoming demand letters in this plugin from the claude-for-legal repository.